**Seeing the layout before it is saved**

Attaching a floor plan, or asking for a floor view when no layout has been stored, starts an attended setup that the Claude for Manufacturing plugin runs once for each site. Nothing is written in that first exchange. The user sees the proposed matches, each with the drawing's spelling and the data's spelling, and approval covers those matches and nothing more. Saving follows in a second turn. The `daily-production-report` skill calls this rule "two turns, never one" and shares it with the `onboarding` skill and `shared/approval-gates.md`.